Yusuf tests his local alert receiver by sending `curl` to his laptop's network hostname, and the only output is `forbidden`. The receiver is a Claude Code webhook channel (research preview), an MCP server that forwards HTTP POSTs into a session. Its Bun handler in `webhook.ts` includes this check:

```ts
const local = /^(localhost|127\.0\.0\.1)(:\d+)?$/i.test(req.headers.get('host') ?? '')
if (!local || req.headers.has('origin')) return new Response('forbidden', { status: 403 })
```

The server accepts only a `Host` of `localhost` or `127.0.0.1`, and it refuses any request that carries an `Origin` header. The check exists because a web page on the same machine can reach the port too. Yusuf fixes his test by addressing `localhost` on the configured port and sending no `Origin` header:

```bash
curl -X POST localhost:8788 -d "build failed on main: https://ci.example.com/run/1234"
```